**My handler for the Claude API's Get File Metadata call is supposed to catch `cmek_key_disabled`, but I can't work out where that string appears. Is it a header?**

It is in the response body. For the Claude API's Get File Metadata endpoint (`GET /v1/files/{file_id}`), a specific code like `cmek_key_disabled` is the value of `error.details.error_code`. Parse the body, go into `error`, then `details`, and read `error_code`.

The same location holds the endpoint's other specific codes: `claude_code_key_creator_not_member`, `cmek_key_network_blocked` and `organization_on_hold`. All four, including `cmek_key_disabled`, come with HTTP status 400, so compare the `error_code` string to tell them apart. Leave a fallback branch as well, since any method can also return the general HTTP errors.